A faster Claude API application is useful only if the speed feature works with its model, its platform and the other things its requests use. The Claude API feature in question has a set of supported models, some requiring a beta header, plus terms for access, rate limits and combinations that are not allowed. That feature is fast mode, and these conditions should be read at `https://platform.claude.com/docs/en/build-with-claude/fast-mode.md` before it is switched on.